Hook resources fall outside what Helm manages, which leaves some cleanup to you after a failed setup of a Claude Platform MCP tunnel (research preview). The leftover Job can be inspected with `kubectl logs job/mcp-tunnel-setup -n mcp-tunnel`. Before trying again, run `helm uninstall mcp-tunnel -n mcp-tunnel` and then `kubectl -n mcp-tunnel delete job mcp-tunnel-setup`. The resource being removed is the pre-install hook Job that runs the tunnel's setup component.